A developer at a property-management firm has several hundred labeled maintenance requests that he wants to reuse as examples for a Claude classifier. He has been embedding them one at a time and wants a tidier loop. The Python `VectorDB` class in the Claude Cookbook guide "Classification with Claude" embeds more than 128 documents by slicing the texts into batches of 128, sending each batch to VoyageAI's `voyage-2` model, and flattening the results:

```python
import voyageai

self.client = voyageai.Client(api_key=api_key)

texts = [item["text"] for item in data]
batch_size = 128
result = [
    self.client.embed(texts[i : i + batch_size], model="voyage-2").embeddings
    for i in range(0, len(texts), batch_size)
]
self.embeddings = [embedding for batch in result for embedding in batch]
```

Here `result` holds one list of embeddings per batch, so the last line merges them into a single flat list. The client is a `voyageai.Client`, separate from the Anthropic client that calls Claude.